When one Claude response asks for several tools, the Rust Model Context Protocol (MCP) tutorial client runs all of them and gathers the outcomes in a `tool_results` vector. For each call it needs to know which tool to run, which identifier to attach to the result, and which arguments to pass, using an empty JSON object if none are given. Those values come from the `name`, `id` and `input` fields of each `tool_use` block.

```rust
let input = tool_use.get("input").cloned().unwrap_or(json!({}));
```